**A task in Claude Desktop on 3P just reached a login page. Am I supposed to paste my password into the chat?**

No. In Claude Desktop on third-party (3P), version 20.3155.0 or later, Claude can show a secure sign-in form during a task when a site needs you. You type the site's password or a one-time code into that form, and the app enters it on the site for you. Claude Desktop keeps what you type in memory only and does not send it to Anthropic. The form is built so that your entry stays out of the conversation with Claude, though one risk remains: when a site displays what you entered, Claude may be able to read it there.